**Remove member** on the Claude Console's Members page acts on either a workspace or the whole organization, depending on the **Workspace** dropdown menu. To remove someone from a single workspace, select that workspace in the dropdown, open the **More actions** menu (three dots) at the end of the member's row, choose **Remove member**, and click **Remove** to confirm. With the dropdown showing **All**, the same option removes the person from the organization.